**Q: My company is turning on SSO for Claude and IT says I'm being added to the app. I have a personal Pro account on my work email. Do I lose it?**

You keep it. When single sign-on (SSO) is enabled for a Claude organization, users on the verified company domain who are added to the SSO application retain access to their existing Free, Pro, Team, Max or Ultra accounts. To switch between the Team or Enterprise plan account and your earlier account, click the profile icon with your initials in the bottom left corner. You also have the option of closing the personal account and bringing over what can move. This applies to users added to the SSO application; those left out are treated differently.